Claude Desktop froze on a translator's Windows PC in the middle of a long conversation, and the helpdesk technician, Noor, wonders whether the freeze caused anything to leave the machine. The agency uses the strictest example settings, with the app's telemetry off.

Something may have left by another route. Even under the Locked down security profile for Claude Desktop on third-party (3P), a set of configuration keys for maximally restricted environments, Windows Error Reporting can act. If the app stops responding or crashes on a device where Windows sends optional diagnostic data, Windows can send Microsoft a dump of the app's memory. That dump can hold conversation text or a credential.

To prevent the upload, Noor excludes the app from Windows Error Reporting. This is a step in addition to the profile's keys, and it concerns devices where Windows sends optional diagnostic data.